**Worked example: a keyboard-driven session in Claude Code 2.1.359**

Priya runs Claude Code behind her company's LLM gateway with Opus 5.5, and her teammate Tomás works alongside her. Both have 2.1.359, the release of January 5, 2027.

A hard refactor comes up, and Priya wants to change effort. She opens `/effort` first, because the release added the cost of each level on gateways, as well as on Bedrock, Vertex AI and Foundry. Later she adjusts effort with Shift+Up/Down. That shortcut was extended to gateways in 2.1.359, with Opus 5.5, Sonnet 5.5, Haiku 5.5 and Fable 5.1, plus later versions of each, so her model is on the list.

Tomás wants fast mode for today's session and no other. He opens the `/fast` dialog and presses `s`, which the release added to turn fast mode on or off for the current session only.

He would also like a different key for accepting a suggested prompt. In `keybindings.json` he assigns a key to the action `promptSuggestion:accept`, in the context `PromptSuggestion`; 2.1.359 added that action for this purpose.

Before leaving, Tomás opens `/skills`, highlights a release-notes skill that belongs to the project, and presses Ctrl+Y. The skill uploads to his claude.ai account, where he can use it in claude.ai and in Claude Code on his laptop at home. The same key would work on a skill of his own. Next morning he edits the skill on his work machine, and Claude Code notifies him that the saved skill has changes on this computer. Pressing Ctrl+Y updates it.